The HTTP helper in a genealogy app hands over only the JSON payload of each live update from Claude and drops the label line above it. The developer worries about telling updates apart and about reassembling the pieces in order.

Both needs are covered by the payloads of a Claude Messages API stream. Each server-sent event (SSE) states its kind twice: once as the SSE event name, such as `event: message_stop`, and again as the matching `type` field in its JSON data.

```sse
event: content_block_delta
data: {"type": "content_block_delta","index": 0,"delta": {"type": "text_delta", "text": "ello frien"}}
```

The app can therefore switch on `type` alone. For ordering, each streamed content block has an `index`, which is its position in the final Message's `content` array. The delta above updates the block at position 0.